**Q: I was told to write my Zoom WebSocket event handlers so that running one twice does no harm. Is that really the advice?**

It is. The property is called idempotency: handling the same event more than once has the same effect as handling it once. The WebSockets preflight runbook in the partner-built Zoom plugin for Claude (anthropics/knowledge-work-plugins) lists "Make event handlers idempotent" under its check on event processing semantics.

Two other points sit in that check. Handle ordering assumptions carefully, and log event IDs and delivery timestamps. The runbook's decision tree returns to the topic, attributing event storms and duplicates to missing dedupe or idempotency logic.